# Design review: an MCP client that skips the ID-JAG exchange

**Plan under review.** A team is adding the enterprise profile from SEP-990 (Model Context Protocol proposal, created 2025-06-04) to its MCP client. The plan reads: "After login through the company's identity provider (IdP), send the stored ID Token to the MCP authorization server and receive an access token. Treat this as the replacement for the existing MCP OAuth profile."

**Finding 1: a step is missing.** In the SEP-990 flow, the stored ID Token goes back to the IdP, where the client exchanges it for an ID-JAG, a second credential issued by the IdP. The IdP evaluates its policy during this exchange, before it responds. The plan as written leaves out the point where that evaluation happens.

**Finding 2: the token request carries the wrong item.** The request to the MCP authorization server includes the ID-JAG. The authorization server validates the ID-JAG and answers with an MCP access token.

**Finding 3: the profile is an alternative.** SEP-990 was designed to augment the existing OAuth profile for cases where an enterprise IdP is in use. Clients can opt in to it when necessary, so the word "replacement" misstates its role.

**Finding 4: the admin goal belongs in the plan.** The extension is meant to let enterprise admins see and control which MCP servers are usable within the organization, and the plan should name that aim.

**Revised order.** ID Token to the IdP, policy evaluation, ID-JAG to the client, token request with the ID-JAG to the MCP authorization server, validation, MCP access token.